**My lead wants a short diff of Claude Sonnet 5 versus Claude Sonnet 5.6 before approving the switch. What goes in it?**

Three things stay the same: a 1M-token context window, 128K tokens of maximum output, and a base price of $2 input and $10 output per million tokens. These four change:

| | Claude Sonnet 5 | Claude Sonnet 5.6 |
| :-- | :-- | :-- |
| Thinking | Adaptive | Adaptive (always on) |
| Default `effort` (Claude API) | `high` | `medium` |
| Reliable knowledge cutoff | Jan 2026 | Oct 2026 |
| Cache read, share of base input price | 10% | 5% |

Flag the effort row: requests that never set `effort` move from `high` to `medium` after the switch.